**Q: What imports and tool list should I start from when defining subagents in code?**

For the Python Claude Agent SDK, import three names from `claude_agent_sdk`:

```python
from claude_agent_sdk import query, ClaudeAgentOptions, AgentDefinition
```

For TypeScript, import `query` and the `AgentDefinition` type from `@anthropic-ai/claude-agent-sdk`:

```typescript
import { query, type AgentDefinition } from "@anthropic-ai/claude-agent-sdk";
```

Claude invokes subagents through a tool named `Agent`, and the example setup lists it among the main query's allowed tools. In Python that is `allowed_tools=["Read", "Grep", "Glob", "Agent"]` inside `ClaudeAgentOptions`. TypeScript spells the option in camelCase: `allowedTools: ["Read", "Grep", "Glob", "Agent"]`. The subagents themselves go in the `agents` option next to that list.